`"code_execution_result"` and `"encrypted_code_execution_result"` are the two non-error values of `b.Content.Type` on a `CodeExecutionToolResultBlock` in the Anthropic Go SDK. The first gives readable `b.Content.Stdout` along with `b.Content.ReturnCode`. The second has no readable stdout, though `ReturnCode` and `Stderr` remain available. Any remaining type is an error, found in `b.Content.ErrorCode`.

```go
case anthropic.CodeExecutionToolResultBlock:
    switch b.Content.Type {
    case "code_execution_result":
        fmt.Println("stdout:", b.Content.Stdout, "exit:", b.Content.ReturnCode)
    case "encrypted_code_execution_result": // no readable stdout
        fmt.Println("encrypted output, exit:", b.Content.ReturnCode, "stderr:", b.Content.Stderr)
    default:
        fmt.Println("error:", b.Content.ErrorCode)
    }
```